**When moving a capture to the new model isn't possible**

Counting broken `thinking` blocks sometimes has to stay on the traffic's existing model, and that works only if the existing model runs the preserved-thinking check. The reason is a 400 from Claude Fable 5.2 that no conversion of the captured request avoids. Two things trigger it: the `computer_20251124` tool when used off Amazon Bedrock, and any advisor that is neither `claude-fable-5-2` nor `claude-mythos-5-2`.